# What a Claude data export contains

A data export is a downloadable copy of the information tied to a Claude account. Individual users on the Free, Pro, Max, and Ultra plans can all request one. Its core is conversation data and the account's user data, together with any voice recordings the user has shared with Anthropic. The original files that the user uploaded are not part of it.

Coverage of other Claude features varies. On the Pro, Max, and Ultra plans, the export carries Claude Duet chats, working notes, and scheduled tasks, while the user's files stay out. Saved monthly recaps are included, with some exceptions. A saved Personal Finance dashboard is not yet included.

Artifacts appear as a list, with a link to each one. An entry can also carry details such as the title, description, type, dates, view counts, and the number of people the artifact is shared with. The artifact's own content is absent: the export has none of its text, files, comments, or earlier versions, and none of the files uploaded to it. Anthropic is also removing artifacts' saved data from exports, so an export may still contain that data until the change reaches the account.

The export additionally holds the user's Claude profile, a list of the artifacts they added or asked to add to their profile or to Explore, and the hearts they have given. Every heart is recorded with the time it was given, and the artifact's link accompanies it if that artifact is still public.